More than safety evaluations appear in the Claude Opus 4.8 system card: it also records the deployment decisions made for the model. Its location differs from that of the Claude Platform guides on pricing, model IDs and deprecations. Those sit under platform.claude.com, while the system card is published on www.anthropic.com, at https://www.anthropic.com/claude-opus-4-8-system-card.